Comparable scores come from a named rubric, and a usable decision comes from asking for a clear recommendation, such as three patterns to steal and three to avoid. Findings mean more to a team when each is measured against its current product, and a score can be checked when it points at a frame in the folder Claude was given. These qualities explain why Claude Academy's competitive heuristic audit prompt for Claude Cowork, built on Nielsen's ten heuristics plus three custom ones, is effective.